Late on a Friday, a platform engineer at an insurance company ships an update to a Claude add-on that colleagues use daily. She worries about Monday: if the update misbehaves, how does everyone get back to the copy that worked?

Anthropic gives this scenario as an example use of the Plugins API, which is generally available to eligible Claude Enterprise organizations. A release pipeline, the automated process that ships updates, can upload a new version of a plugin and, if something breaks, switch members back to the version they had before.

This works because the API lets admins both publish versions and choose which version members get. Her pipeline needs an Enterprise Admin API key with `write:plugins`, the permission for publishing and setting versions, created by the primary owner in Organization settings > API.